**Should I treat a quiet gap in the thinking stream as a dropped connection?**

*Q: My Python app streams Claude's summarized reasoning. A paragraph lands, nothing happens for a bit, then another paragraph lands. I'm tempted to flag those gaps as failures and retry.*

A gap alone doesn't signal a failure. When you stream a thinking summary on the Claude API (`display` set to `"summarized"` in the `thinking` parameter), the thinking can be delivered in large chunks with pauses between them. Bursts like the ones you describe are expected, so keep reading events and print each `thinking_delta` when it shows up.

A separate delay applies to Claude Opus 5.6 and Claude Sonnet 5.6: on those two models the summary arrives after the reasoning ends, so it prints after a pause.